**Code review: a Zod structured output in the TypeScript Claude Agent SDK**

The pull request asks an agent for a feature plan through structured outputs, the Claude Agent SDK feature that returns schema-validated JSON in the result message's `structured_output` field. The schema is written with the Zod library.

```typescript
const FeaturePlan = z.object({ feature_name: z.string(), summary: z.string() });
const schema = z.toJSONSchema(FeaturePlan);

for await (const message of query({
  prompt: "Plan how to add dark mode support to a React app.",
  options: { outputFormat: { type: "json_schema", schema } }
})) {
  if (message.type === "result") {
    console.log(message.structured_output);
  }
}
```

**The conversion lacks a target.** Zod aims at draft 2020-12 unless told otherwise, and schemas declaring a version later than draft-07 are rejected by the SDK. Pass `{ target: "draft-7" }`.

**No type is derived.** Adding `type FeaturePlan = z.infer<typeof FeaturePlan>` gives the rest of the code a type that matches the schema.

**The result check is too loose.** A `"result"` message can report an error. The condition also needs `subtype === "success"`, a false `is_error` and a present `structured_output`.

**The data is never parsed.** `FeaturePlan.safeParse` returns an object whose `data` is the typed plan when `success` is true.

**Nothing catches a failure.** A single-shot `query()` throws once it has yielded an error result like `error_max_structured_output_retries`.

The `outputFormat` option is correct as submitted. The revised version follows:

```typescript
import { z } from "zod";
import { query } from "@anthropic-ai/claude-agent-sdk";

const FeaturePlan = z.object({ feature_name: z.string(), summary: z.string() });
type FeaturePlan = z.infer<typeof FeaturePlan>;
const schema = z.toJSONSchema(FeaturePlan, { target: "draft-7" });

try {
  for await (const message of query({
    prompt: "Plan how to add dark mode support to a React app.",
    options: { outputFormat: { type: "json_schema", schema } }
  })) {
    if (message.type === "result" && message.subtype === "success" && !message.is_error && message.structured_output) {
      const parsed = FeaturePlan.safeParse(message.structured_output);
      if (parsed.success) {
        const plan: FeaturePlan = parsed.data;
        console.log(plan.feature_name);
      }
    }
  }
} catch (error) {
  console.error(`Session ended with an error: ${error}`);
}
```